**I have to hand over a report on how Claude is configured across our Slack. What caveats belong in it if the data comes from the Claude Tag API?**

List five, because an audit through this API (beta, Claude Enterprise organizations only) has known gaps:

- A Bundle is a named set of access such as connectors and repositories, and its targets show only channel and workspace attachments.
- Bundles that Claude Tag manages are left out.
- Channel lists contain only channels that are set up.
- Slack Enterprise Grid workspaces that aren't set up are missing.
- A channel shared across Grid workspaces can behave differently from what the API returns.

Check claude.ai for the access and channels that the lists omit before you call the report complete.